After an update, Devi noticed that when Claude Code set up a separate working copy of her game's repository, the three commits she had not yet pushed were missing from it.

Those copies are git worktrees, and Claude Code 2.1.133 (May 7, 2026) added the `worktree.baseRef` setting to choose their starting point. It covers the `--worktree` flag, `EnterWorktree`, and agent-isolation worktrees. The value `fresh` branches from `origin/<default>`, the remote's default branch, and `head` branches from local `HEAD`. Because `fresh` was the default, this release moved `EnterWorktree`'s base back to `origin/<default>`; it had been local `HEAD` since 2.1.128. That explains Devi's missing commits. To keep unpushed commits in new worktrees, she sets:

```
worktree.baseRef: "head"
```